`sdk.lib` is the library that a Zoom Video SDK for Windows project has to link against. If it isn't linked, the build reports an "Unresolved external symbol" error. The troubleshooting guide in the Zoom plugin, part of the anthropics/knowledge-work-plugins repository, corrects this with two entries in the project's linker settings, one for the folder and one for the file:

- Additional Library Directories: `$(SolutionDir)SDK\lib`
- Additional Dependencies: `sdk.lib`